Folders, image sets and image set groups in Concentriq LS each have a pair of tools that Claude can use. Folders have `get_folder` and `list_folders`. Image sets have `get_image_set` and `list_image_sets`, and image set groups have `get_image_set_group` and `list_image_set_groups`. These six tools are part of the Concentriq LS plugin, the Claude marketplace entry for searching, annotating and getting insights on pathology images.